**How to read the tool names in the Taktile connector for Claude**

The Taktile connector in the Claude marketplace brings a Taktile workspace into Claude, and its tools follow one naming pattern. Each name begins with a prefix for the tool's area, followed by a double underscore and then the action. The prefixes include `agents__`, `ai__`, `audit__` and `case_management__`.

1. Split the name at the double underscore. In `agents__list_agents`, the area is `agents` and the action is `list_agents`. In `case_management__get_case`, the single underscore inside `case_management` is part of the prefix.

2. Within `agents__`, check whether the action concerns a Taktile Agent or a version of one. The agent-level tools include `agents__create_agent`, `agents__update_agent` and `agents__list_agents`. The version tools include these:

```
agents__create_agent_version
agents__duplicate_agent_version
agents__get_agent_version
agents__update_agent_version
agents__list_agent_versions
agents__list_agent_versions_depending_on_flow
```

3. Look for the remaining `agents__` groups. The agent playground has two tools, `agents__invoke_agent_playground` and `agents__read_playground_session`. Credentials also have two, `agents__list_credentials` and `agents__test_credential`. The prefix also covers `agents__list_models`.

4. Keep the full name when the same action appears under two prefixes. The action `list_models` appears as `agents__list_models` and again as `ai__list_models`, so only the prefix tells the two apart.

5. Read the shorter areas the same way. Under `ai__` the connector lists `ai__get_quotas` beside `ai__list_models`, and under `audit__` it lists `audit__list_events`.